**The `screenshot` action and two config types**

`screenshot` is an action of the computer toolset in the Claude beta Messages API that takes a screenshot of the screen. Its input type is `BetaComputerScreenshotInput`. Config overrides for the action are held in a separate object, `BetaComputerScreenshotConfig`. The `scroll` action has a matching object for its own overrides, `BetaComputerScrollConfig`.

```
BetaComputerScreenshotConfig   config overrides for screenshot
BetaComputerScrollConfig       config overrides for scroll
```